**I manage a coordinator agent and a researcher agent with the Anthropic Terraform provider. Sometimes I want the coordinator to follow every researcher update, and sometimes I want it frozen on a known-good version. What controls that?**

The `version` you write in the `predefined_agents` entry decides it. That list, under `subagents.enabled` or `workflows.enabled` in an `anthropic_beta_agent`'s multiagent settings, names the agents available for delegation or workflows.

Reference the researcher's `version` attribute and the entry follows it. Every change to an agent publishes a new version, so an apply that modifies the researcher updates the list too:

```hcl
{ agent = { id = anthropic_beta_agent.researcher.id, version = anthropic_beta_agent.researcher.version } }
```

Write a literal number and the entry is pinned there, whatever happens to the researcher later:

```hcl
{ agent = { id = anthropic_beta_agent.researcher.id, version = 1 } }
```